**Why a local preview address triggers a configuration error**

A path, a query, or a port that differs from the entry's `port` causes Claude Desktop's Code tab to report a local preview address as a configuration error. The message names the address and shows how to fix it. The restriction exists for security, and it applies to the `url` field in `.claude/launch.json` when the host is `localhost`, a `*.localhost` subdomain, `127.0.0.1`, or `::1`. Written as a bare origin on the matching port, such as `https://localhost:8443` for an entry with `"port": 8443`, these addresses open directly, the same way the default `http://localhost:<port>` does.